Someone who wants a brief introduction to how far AI answers can be relied on, and who has about five minutes to spare, can find it in a Claude Academy video. The 5-minute tutorial takes up the question of trust in what an AI says and argues that the answer is more nuanced than yes or no. Its title is "Can you trust what AI tells you?"